**Teaching Claude to spot sarcastic tweets**

A tweet that cheers for a flight delay uses upbeat words to express a complaint, so it risks getting the wrong label in a "Positive" or "Negative" classification prompt for Claude. The following addition to the prompt addresses that risk:

```
Be especially careful with tweets that contain sarcasm.
For example:
<sample_input>
Oh yeah, I really needed a flight delay tonight! Excellent!
</sample_input>
<ideal_output>
Negative
</ideal_output>
```

The first line names the danger, and the tagged pair demonstrates the right answer. Pairing a warning with an example in this manner is how multi-shot prompting, the use of sample input/output pairs, handles a corner case.